`scratchpad_dir` is the field in which Claude Code hooks receive the path of the current session's scratchpad. Hooks are scripts that run at specific points in a session, and the scratchpad is the per-session directory where Claude keeps temporary files such as drafts and helper scripts. A person working in the session doesn't need the field: asking Claude for the scratchpad's exact path is enough.